PARTLY PROVEN is the most an uplift can earn when its baseline rests on a hand-typed table or on a file of bare counts. Three kinds of evidence make the `BASELINE.md` numbers count: JUnit or `.trx` XML with per-test results, a per-test JSON map, or a raw runner log containing a summary line. The file must sit in `analysis/$system/baseline/`, with `$system` naming the system, or be cited on a `Recorded:` or `Machine-readable:` line of `BASELINE.md`. Claude Code's code-modernization plugin makes this check in `modernize-verify`.